**Claude Code says "Usage credits required for 1M context", but I have plenty of session and weekly usage left. Is this a bug?**

It isn't a bug, and it isn't about how much usage you have left. The error begins like this:

```text
API Error: Usage credits required for 1M context
```

Your request needs the extended context window of 1M tokens, and your plan includes that window only through usage credits. Claude Code is reporting an entitlement check, which asks whether you're allowed to use the 1M window at all, rather than an exhausted quota. That is why the error fires even while your session and weekly allowances still have capacity. Some plans include 1M context directly, and others require usage credits for it.